To let Claude Opus 5.6 size its own reasoning while the developer only steers the depth, a Python request to the Claude API combines two arguments, with 16000 output tokens available for thinking plus the reply:

```python
client = anthropic.Anthropic()

client.messages.create(
    model="claude-opus-5-6",
    max_tokens=16000,
    thinking={"type": "adaptive"},
    output_config={"effort": "high"},
    messages=[{"role": "user", "content": "..."}],
)
```

Here `thinking={"type": "adaptive"}` selects adaptive thinking, and `output_config={"effort": "high"}` sets the effort level, of which `high` is just one example.